Financial Datasets is a plugin in the Claude marketplace, where it carries the tagline "Access stock market data". Its page is at claude.com/marketplace/plugins/financial-datasets and has an "Add to Claude" link for adding the plugin. The listing describes the U.S. stock market data the plugin provides and names the tools it gives Claude, such as `get_stock_price` and `get_filings`.